Overnight, a translation-agency batch job has Claude query a glossary tool across many turns. With unlimited retries it can spin forever, and with a lifetime total of three it quits long jobs over scattered hiccups.

A streaming tool runner in the TypeScript SDK is best capped on consecutive failures. The counter resets whenever a turn completes, meaning `finalMessage()` has resolved.

```typescript
class TruncatedToolInput extends Error {}

for (let attempt = 0; ; attempt++) {
  try {
    for await (const messageStream of runner) {
      for await (const event of messageStream) { /* display */ }
      const message = await messageStream.finalMessage();
      attempt = 0;
      // check message.stop_reason here
    }
    break;
  } catch (err) {
    if (err instanceof Anthropic.APIError || err instanceof TruncatedToolInput || attempt >= 2) {
      throw err;
    }
    runner = client.beta.messages.toolRunner({ ...runner.params });
  }
}
```

The error is rethrown when `attempt >= 2`, when it is an API error, or when it is `TruncatedToolInput`, the app's own deliberate error for cut-off tool input.